**I keep copying ticket descriptions into my coding assistant by hand, and it's tedious. How do Ramp's engineers get ticket details to Claude Code?**

They connect their project management systems directly to Claude Code. Anthropic's customer story on Ramp, the financial operations platform, calls this ticket-to-code automation. With the connection in place, Claude Code pulls the ticket's context, understands the requirements and implements a solution. The story stresses that this happens without manual information transfers, so the copying step you describe drops out. It is one of several cases where Ramp linked Claude Code to existing systems, along with its testing frameworks and its observability stack.